Support tickets at a recruiting software company show a pattern. Claude can reach the product, yet each recruiter who asks for a candidate shortlist gets a different order of steps and a different format, depending on how they phrased the request. Amara, the integration's developer, has been sending customers sample prompts to paste.

Skills are the piece of a Claude plugin that addresses this. An MCP connector gives Claude access to the product, but on its own it leaves Claude to work out the workflow from tool names. Skills belong in the plugin when the developer wants Claude to use the product the way it's meant to be used, instead of however each user happens to prompt.

Amara moves her guidance into skills, which hold three things: the sequence of steps, the defaults, and what good output looks like.